To download more tech news articles for the venture capital analyst chatbot in the Claude Cookbook's March 6, 2024 Claude and MongoDB RAG (retrieval-augmented generation) tutorial, remove the `#` in front of additional Parquet URLs. By default the Python notebook fetches a single file, 0000, while files 0001 to 0005 sit commented out in the `parquet_files` list. All of them belong to the Hugging Face tech-news-embeddings dataset.

```python
parquet_files = [
    "https://huggingface.co/api/datasets/AIatMongoDB/tech-news-embeddings/parquet/default/train/0000.parquet",
    "https://huggingface.co/api/datasets/AIatMongoDB/tech-news-embeddings/parquet/default/train/0001.parquet",
]
```